`slack_channel_enabled` arrives with a `400` when a channel removal in the Claude Tag API (beta, Claude Enterprise organizations only) removes nothing because Claude is on. It doesn't matter whether the Slack channel's own setting or an inherited one turns Claude on: the fix is to turn Claude off on the channel itself, not on its workspace. A related result, `503`, also removes nothing. It means that the API couldn't read the settings it needs to check whether Claude is on, so send the request again.